**Q: For the Claude Cookbook zoom tool, do I define the region as 0–1 fractions, or as x, y, width, height?**

Neither. The recipe's `ZOOM_TOOL` is a `ToolParam` from the anthropic Python SDK, named `"zoom"`, and its `input_schema` describes the rectangle by its four edges in absolute pixels. All four are required integers: `x1` is the left edge, `y1` the top edge, `x2` the right edge (must be greater than `x1`) and `y2` the bottom edge (must be greater than `y1`). The origin is the image's top-left corner. Anthropic's vision coordinates guide recommends pixel coordinates over normalized ones. Here is the `input_schema` value with descriptions and the optional `image_index` property omitted:

```python
{
    "type": "object",
    "properties": {
        "x1": {"type": "integer"},
        "y1": {"type": "integer"},
        "x2": {"type": "integer"},
        "y2": {"type": "integer"},
    },
    "required": ["x1", "y1", "x2", "y2"],
}
```